A landscaping firm's profile app shows blanks for a designer who says her Claude instructions are saved. At a previous employer, she let an account-migration prompt expire unanswered. That history can explain the blanks. A domain claim asks people to either move their personal account's data into an organization or start fresh without it. The Compliance API's user preferences endpoint (beta, Claude Enterprise only) withholds both `conversation_preferences` and `cowork_global_instructions` for any member who chose to start fresh in a domain claim or missed the deadline to respond. The claim may involve any organization, including one outside the firm's parent organization. Such a member is left out of the default response from `GET /v1/compliance/organizations/{org_uuid}/user_preferences` and shows `null` for both values with `include_unset=true`. The response never says that withholding is the reason.